Every failed Claude API call in a veterinary clinic's appointment-reminder tool pages the on-call developer with the same alert, whether the office internet is down or the request was rejected. She wants different reactions for different failures.

The Claude API SDKs let her code sort errors at four levels. The narrowest is a specific error code, a name such as `enforced_spend_limit_reached` that identifies one exact cause. Next is an HTTP status, such as 429. The third is a connection failure, in which no response came back at all. The last covers any other error response. In Python, these map to classes such as `anthropic.EnforcedSpendLimitReachedError`, `anthropic.RateLimitError`, `anthropic.APIConnectionError` and `anthropic.APIStatusError`, and each can trigger its own alert.

She should update the SDK first, because these patterns need its latest version. Narrow branches go before broad ones.